**Self-check: dreams in Claude Managed Agents, with answers**

Dreams are asynchronous jobs, available in research preview on the Claude API, in which Claude reorganizes an agent's memory store using past session transcripts and writes the result to a new store. Try each question before reading its answer.

**1. A tutoring agent has 140 finished sessions. Can one dream read them all?**

No. The `session_ids` array of the `sessions` input holds from 1 to 100 sessions, so 140 is over the limit by 40. An empty array is below the minimum. Whichever transcripts are passed, Claude mines them for patterns and insights and folds those into the output store.

**2. Which of these `instructions` values is likely to have an effect?**

(a) "Focus on coding-style preferences; ignore one-off debugging notes."
(b) "Change sentence X to Y."
(c) "Leave the list of course topics unchanged."
(d) "Fix the count in section Z."

Options (a) and (c). The optional `instructions` field (`Instructions` in C# and Go) is meant for high-level guidance: focus areas, content to preserve, and output conventions for the whole store. Options (b) and (d) aim at specific lines and generally produce no change, because the pipeline synthesizes from its inputs and is not a text editor for the store.

**3. A team wants to write the prompts itself and define what happens to each transcript. Where should it look?**

The Claude Cookbook recipe "Dreaming with a dynamic workflow" shows how to build a custom dream. The developer chooses the prompts and models, and decides when the dream runs, which transcripts it reads and what it does with them.